**How do I read these "403 Forbidden" dispatcher lines?**

*New to this. Before upgrading self-hosted Claude Managed Agents from 0.16.0 on Kubernetes, I ran the command below and got some output. What am I looking for, and is one run enough?*

```bash
kubectl -n cma logs deployment/cma-dispatcher --since=6m \
  | grep "could not check the claim's session" | grep "403 Forbidden"
```

In each line, the value after `session_id` names a session. Those are sessions that were deleted or lost in a restore, and an upgrade from 0.16.0 or earlier can permanently delete their `/workspace` volumes.

One run can come up short. The dispatcher, which manages an environment's sandboxes, writes these lines every 5 minutes. If a session that you expect is absent, wait and run the command again. Repeat it for each environment, substituting its namespace for `cma`, and copy the files before stopping the old release.